**Q: What comes out of Step 1 of the Claude Code Migration Kit, and how do I decide what belongs in the rulebook?**

Step 1 produces three artifacts, built in parallel and audited together: the rulebook, the dependency map and the gap inventory.

The rulebook starts from `templates/RULEBOOK.md`, which you copy to `migration/RULEBOOK.md` in the target repo. It takes every decision a translator could make two ways and decides it once. The test for inclusion is the meta-rule: "if two agents could answer differently, it goes in the rulebook."

You draft it in a conversation with Claude. Agents then survey the codebase for facts, such as "how many struct fields" or "how many uses tree-wide", and adversarial reviewers audit it, each covering one mistake class.